**Running the Claude Code GitHub Action without an API key**

A workflow using `anthropics/claude-code-action@v1` can skip the Anthropic API key in several cases. Teams on Amazon Bedrock, Google Cloud's Agent Platform or Microsoft Foundry sign in with their cloud account through `use_bedrock`, `use_vertex` or `use_foundry`, bypassing the Claude API. A Claude subscription supplies `claude_code_oauth_token`. Workload identity federation, configured via a Claude Console service account, avoids a stored secret altogether. Outside those cases, a run that calls the Claude API must be given the `anthropic_api_key` input.